An execution thread inside a Managed Agents `session` on Amazon Bedrock has its own object type in the Claude API's beta interface. When a client requests one thread through `GET /anthropic/v1/sessions/{session_id}/threads/{thread_id}`, the Get Session Thread (Amazon Bedrock) endpoint answers with that type, whose name is `BetaManagedAgentsBedrockSessionThread`.